**Worked example: one client review with Claude for Financial Advisors**

Suppose an advisor has an annual review scheduled and has installed Anthropic's Claude for Financial Advisors plugin, which bundles connectors (links to the firm's systems) with skills (support for specific tasks).

*Before the meeting.* The advisor runs Pre-meeting prep. This skill consolidates information from connected systems, including the client's holdings, recent account activity and open items from prior meetings, into one brief for the advisor to review. The firm in this example has connected Wealthbox, which gives Claude client records and meeting history for onboarding, meeting prep and follow-up. It has also connected Zocks, the AI meeting assistant for financial advisors, which supplies the profiles, goals, life events and commitments captured from conversations.

*An estate question.* Because the client wants to discuss the estate plan, the advisor adds the Estate and tax brief skill. It checks the plan against actual account titling and beneficiaries and looks back at the prior year's taxes. If a named beneficiary does not match the plan, the mismatch surfaces for the advisor to review, and the skill can create a CRM follow-up task.

*After the meeting.* Post-meeting notes and follow-up takes the transcript and produces three things in one pass: a client summary, a recap email and CRM tasks.

*Approval.* The recap email is still a draft at this point. Anthropic designed the suite so that the advisor stays in control, with approval required on critical tasks. Claude stages administrative actions such as CRM updates and draft client communications for review and approval. Investment recommendations, client communications, compliance determinations and other regulated activities remain subject to human review and approval.